**Caching marker under `configs` for browser use?**

*I figured per-member settings live in `configs`, so that's where I planned to mark the last member of the browser use toolset for prompt caching on the Claude API. Right spot?*

No, `cache_control` isn't accepted inside a member's `configs` entry. The browser use toolset's members load together as one definition, which is why a member's configuration can't carry a cache breakpoint (the point up to which the prompt prefix is cached).

Move the marker up a level. Add this field to the browser use toolset entry itself in your `tools` array:

```json
"cache_control": { "type": "ephemeral" }
```

The breakpoint then falls after the toolset's definition. Computer use follows the same rule, and an `mcp_toolset` likewise takes the marker on its own entry.